**I heard Boris Cherny has personal tests for new models, and that earlier models were already passing all of them before Fable. True?**

The first half is right and the second is not. In the Ramp episode of Office Hours, Boris Cherny, creator of Claude Code at Anthropic, said he has tests that he gives every model when it comes out. By his account, no previous model was able to do all of them, and Fable was the first that "just did all the things." It wasn't effortless in every case: he added that when Fable struggled, he used a dynamic workflow, in which Claude orchestrates a bunch of subagents.